**Q: Procurement wants a list of every place where we can run Claude's desktop-control tool, plus any gaps. What do I send them?**

The feature is the computer use tool, and it's listed as stable on seven platforms:

- Claude API
- Claude Platform on AWS
- Amazon Bedrock
- Amazon Bedrock (bedrock-runtime)
- Microsoft Foundry
- Claude Models on Google Cloud (Anthropic managed)
- Claude Models on Google Cloud (Google managed)

The gap to flag is Claude Managed Agents, where the tool (`computer_toolset_20260801`) isn't currently available. Add a note that the accepted tool version depends on the model. Claude Opus 5.5 on the Claude API, for example, takes only the toolset, while Claude Sonnet 4.6 needs the earlier `computer_20251124` version with a beta header.